**`rbac_group_name` in Get Connector Usage rows**

`rbac_group_name` holds the resolved display name of an RBAC (role-based access control) group in rows from Get Connector Usage (`GET /v1/organizations/analytics/connectors`), a beta Claude API endpoint for Claude Enterprise plans that requires the `read:analytics` scope. It is returned alongside `rbac_group_id` when name resolution is available. The value is null if the group has been deleted or its name could not be resolved. `rbac_group_id` remains the stable key for the group.